Skipping the Microsoft Entra exchange is possible for an AKS workload that calls the Claude API. Rather than redeeming its Kubernetes-projected service account token at Entra and forwarding the result, the pod can give the projected token straight to Anthropic. That token is signed by the cluster's OIDC issuer, so the cluster's issuer is what gets registered with Anthropic instead of the Entra tenant. This direct route is WIF (Workload Identity Federation) with Kubernetes, the alternative to Entra Workload Identity on Azure Kubernetes Service.